**Questions and answers: §512(f) risk according to the ip-legal takedown skill**

These answers reflect the DMCA takedown skill in the ip-legal plugin of Anthropic's claude-for-legal repository, whose drafts are meant for attorney review.

*What does 17 U.S.C. §512(f) do?*
The warning gate that the skill shows before a notice is delivered says §512(f) creates liability for knowing material misrepresentations.

*Which takedowns are most exposed?*
The gate names three situations as the fact pattern the provision was written for: the targeted material is in fact licensed, it is owned by someone else, or it is fair use.

*Does the perjury statement cover the sender's fair-use conclusion?*
No. The skill explains that the perjury statement applies to the sender's authority and to the accuracy of the identification, and not to the fair-use determination itself. It adds that §512(f) liability reaches both.

*Has anyone lost over a bad-faith takedown?*
The skill says yes. Its gate cites *Online Policy Group v. Diebold*, 337 F. Supp. 2d 1195 (N.D. Cal. 2004), *Lenz v. Universal*, 801 F.3d 1126 (9th Cir. 2015), and *Stephens v. Clash*, 796 F.3d 281 (3d Cir. 2015).

*Where can a non-lawyer find counsel before sending?*
The first suggestion is the referral service of the relevant professional regulator. That means the state bar in the US, the SRA or Bar Standards Board in England & Wales, and the Law Society in Scotland, Northern Ireland, Ireland, Canada or Australia. In the US, the ABA IP section also has a referral roster. Individual creators and small businesses are pointed to law school IP clinics.